# A conversation about an overnight manual

Priya needed a very long operations manual and showed Tom her Python SDK draft:

```python
import anthropic
from anthropic.types.beta.message_create_params import MessageCreateParamsNonStreaming
from anthropic.types.beta.messages.batch_create_params import Request

client = anthropic.Anthropic()

message_batch = client.beta.messages.batches.create(
    betas=["output-300k-2026-03-24"],
    requests=[
        Request(
            custom_id="ops-manual",
            params=MessageCreateParamsNonStreaming(
                model="claude-opus-5-5",
                max_tokens=300_000,
                messages=[
                    {"role": "user", "content": "Write a full warehouse operations manual."}
                ],
            ),
        ),
    ],
)
```

**Tom:** That is extended output, the beta on the Message Batches API. The value in `betas` lifts the `max_tokens` cap from 128,000 to 300,000. It only works in batches, on a model with a batches ceiling in the output limits table.

**Priya:** That is why I picked Claude Opus 5.5. On Claude Opus 5.6 or Claude Sonnet 5.6, asking for over 128,000 fails even with the header, and I might only learn that when the batch ends. Can I promise the manual within the hour?

**Tom:** I wouldn't. One 300,000-token response can need over an hour by itself, so plan around the 24-hour processing window.

**Priya:** So a day is guaranteed?

**Tom:** No. Many batches finish sooner, but the time varies with batch size, current demand and your request volume. It might use the full 24 hours, and a batch can expire without completing in that time.

**Priya:** Does the longer output come at a different rate?

**Tom:** It is billed at standard batch pricing. That means 50 percent off standard API prices on all usage, which covers input tokens, output tokens and any special tokens.